A marketing copy tool has a browser frontend that posts a customer identifier along with each prompt. The backend forwards that identifier to Claude unchanged, from five different route handlers.

The identifier is a user profile ID, the `uprof_` value that the Claude API reads from the `anthropic-user-profile-id` header to attribute a request to one end customer. Trusting the browser for it is unsafe: an end customer could swap in another customer's ID and send requests under that profile. Since a restriction or ban can apply to a single profile, the attribution needs to be right.

The backend should determine who is signed in, then take the ID from its own record of that customer, never from a value the client sends. It should also set the ID in one shared place, such as a gateway or an API client wrapper, instead of in five handlers.